**`sandbox.ripgrep` in Claude Code 2.1.232**

`sandbox.ripgrep` is the Claude Code setting that overrides the ripgrep binary used by the sandbox. Version 2.1.232 limited where it is honored to user settings, managed settings and settings passed with `--settings`; project settings lost the ability to override that binary. The managed settings approval dialog also began requiring approval for server-managed sandbox binary overrides, namely:

```
sandbox.bwrapPath
sandbox.socatPath
sandbox.ripgrep
```